At the end of the quarter, Gareth, a finance analyst, gets a message from his director: how much did the marketing department spend on storage between April and June? The company is an Eon customer, and Gareth does not work in the cloud consoles.

The Eon plugin for Claude includes `cost-explorer-query`, a skill that answers Eon customer questions about cloud-resource consumption. It handles questions such as how many GB/month or USD/credits an account, project, or department spent on EC2, RDS, S3, Azure, or GCP storage, across any time range.

Gareth's question fits because it has each of those parts: a department as the scope, USD as the unit, storage as the resource, and April to June as the time range. He could equally ask for GB/month, or name a single account or project in place of the department.